**Custom worker requirement on Claude Models on Google Cloud**

Claude Models on Google Cloud (Anthropic managed) supports `self_hosted` environments for Claude Managed Agents (beta) on one condition: you write the worker. That program calls the Environments Work endpoints directly and signs in with Google Cloud credentials. `ant beta:worker` and the worker helpers in the Python, TypeScript and Go SDKs don't support the platform, and an environment key generated in the Console doesn't work on it.